**File name characters in an `app.downloadFile` `uri`**

The `uri` of a file in an MCP App's `app.downloadFile` request supplies the saved name through its last path segment, and its percent-encoding isn't decoded. A space is therefore written as a literal space, not as `%20`.

```ts
uri: "file:///shopping list.csv"
```

Certain characters are replaced with `_` in the saved name. They include `%`, `:`, `"`, `*`, `<`, `>`, `|`, `~`, and `\`. These rules apply to files that an MCP App, an MCP server's interactive UI, saves from Claude to the user's device.